A cost estimate that assumes cached tokens always cost a tenth of normal input will be wrong for eight Claude models. Claude Opus 5.6, Opus 5.5, Sonnet 5.6 and Sonnet 5.5 bill them at 5% of base input price. Claude Fable 5.2, Mythos 5.2, Fable 5.1 and Mythos 5.1 go lower, at 2.5%. The 10% figure holds only for the remaining models. This charge is the prompt caching cache read price, and no single rate covers every Claude model.